`owner_missing` is a reported finding of the `owner-liveness-sweep` action in anthropics/claude-plugins-community. It marks an owner login that no longer resolves because it was deleted or renamed away. The finding is split by disposition:

- `verify-successor` applies when the owner's repos still resolve at a canonical successor location, typically after a publisher rebrand or transfer. The step to take is to verify the successor and refresh/re-pin the listing.
- `review` applies when no repo resolves either, and the entries themselves need to be reviewed.